A balance printed as `846,492.356`, another as `0.386`, a tiny one as `3.54e-07` and an absent one as `—` all follow one set of display rules. Three decimal places is the maximum; thousands get commas from 1,000 upward; values under 0.000001 use scientific notation; and an em dash stands in for null or missing amounts. These rules govern token amounts in the report of `tres-asset-balance-validation`, the TRES Finance plugin skill for Claude Code that checks TRES balances against DeBank. Its `formatAmount` function handles the tiny case with this line:

```javascript
if (Math.abs(n) < 0.000001) return n.toExponential(2);
```